**Q: Where does the Claude Messages API officially report what happened to the thinking blocks I send back? I've been guessing from token counts.**

Read `input_transformations`, a top-level array in the response body that sits next to `usage`. Send the beta header to get it:

```http
POST /v1/messages
anthropic-beta: thinking-binding-controls-2026-08-01
```

With that header, every response from a thinking-capable model includes the array. It is the contract for reporting replayed blocks that were dropped or that failed a check. It matters most on models with preserved thinking, such as Claude Fable 5.2 or Claude Haiku 5.5, where each block's `signature` binds it to the `system` prompt, `tools` and messages that came before it. The array lists one entry per affected block.